To mark tool output for prompt caching in Go, put the cache setting on the content that your handler returns. Anthropic's Go SDK tool runner, a beta helper that executes Claude's tool calls, leaves the enclosing `tool_result` block out of reach, but an inner block such as a text block accepts `cache_control`. In Go code the field is `CacheControl`. The handler below uses `SearchDocumentsInput`, an application-defined input type.

```go
func(ctx context.Context, input SearchDocumentsInput) (anthropic.BetaToolResultBlockParamContentUnion, error) {
	return anthropic.BetaToolResultBlockParamContentUnion{
		OfText: &anthropic.BetaTextBlockParam{
			Text:         fmt.Sprintf("Found 3 documents matching: %s", input.Query),
			CacheControl: anthropic.NewBetaCacheControlEphemeralParam(),
		},
	}, nil
}
```